**Q: Our team shares a Slack channel with an outside vendor. Can Claude Tag work in there, or only in our internal channels?**

It can work there. On October 14, 2026, Anthropic's Claude changelog announced that Claude Tag is now supported in Slack Connect channels, and it labeled the release as a beta. Slack Connect channels are the ones that you share with another organization, so a shared vendor channel is exactly this case. Claude won't start answering there by itself, though. The option is off by default, and an Owner or a Claude Tag admin has to let Claude answer in those channels.